Fatima, who runs a bookkeeping practice, wants experience with her accounting software to count for 60 percent of each applicant's score. She asks whether that split is reasonable.

Under the hiring-screener skill in Anthropic's Small Business plugin, it is too much for one item. The skill's rubric, its list of what the job actually requires, assigns weights to the should-have criteria, the scored differentiators that produce the ranking. Those weights total 100, and any single criterion is capped at 40. The stated reason is that above 40 the rubric is really a one-question screen, and everything else is decoration. Fatima can give software experience 40 at most and must spread the remaining 60 or more across her other should-have criteria. The skill's sample rubric for a commercial service tech shows a split within the cap: 35, 25, 20, 15 and 5.